"Mantle" in a class or function name marks the Anthropic client SDK's dedicated client for Claude in Amazon Bedrock, which serves the Messages API on the `bedrock-mantle` endpoint. It comes from the SDK's Bedrock-specific package or module, and its exact name depends on the language:

| Language | Mantle client |
| --- | --- |
| Python | `AnthropicBedrockMantle` |
| TypeScript | `AnthropicBedrockMantle` |
| C# | `AnthropicBedrockMantleClient` |
| Go | `bedrock.NewMantleClient` |

Python and TypeScript share one name, C# adds a `Client` suffix, and Go exposes a function that returns the client together with an error.